**Should neighboring blocks be tidied up when a result is swapped in?**

No. How a wait ended is recorded in the wait call's answer, so it remains even beside a new result, as does every other block. Only the finished call's block changes. Here the final outcome replaced job 12's first `status: "running"` block after Claude's reply came back empty:

```json
{"role": "user", "content": [{"type": "tool_result", "tool_use_id": "toolu_01", "content": "Job 12: 227 passed, 1 failed: test_login"}]}
```

If you send `thread`, review its limits before such an edit. This is how async tools on the Claude Messages API handle a response left out of `messages`.